**New to Claude Managed Agents here. How do I narrow a file listing to one session in Go, and do I need to handle pages myself?**

Set `ScopeID` to the session's ID and include the Managed Agents beta constant in `Betas`. The Anthropic Go SDK method `client.Beta.Files.ListAutoPaging` returns an auto-paginating iterator, so a plain loop walks the results.

```go
files := client.Beta.Files.ListAutoPaging(ctx, anthropic.BetaFileListParams{
    ScopeID: anthropic.String(session.ID),
    Betas:   []anthropic.AnthropicBeta{anthropic.AnthropicBetaManagedAgents2026_04_01},
})
for files.Next() {
    f := files.Current()
    fmt.Printf("%s %q\n", f.ID, f.Filename)
}
if err := files.Err(); err != nil {
    panic(err)
}
```

`files.Next()` advances the iterator and `files.Current()` gives the file it is on. The listing call returns no error value of its own, so check `files.Err()` once the loop ends.